**One of our clients has two linked user profiles. They enabled a Cyber Verification Program access level on the first. Does the second inherit it?**

It doesn't. Cyber Verification Program access levels are set per linked user profile. Most programs that an end customer's Anthropic organization is approved for apply to a user profile's requests once the profile is linked in the Verification Portal, but these access levels are the exception. Your client needs to open the program's page in the portal at `portal.anthropic.com` and turn the level on for the second profile as well. A second condition sits on your side: an access level applies only where Anthropic allows it for your platform. The client turning a level on isn't enough if Anthropic doesn't allow that level for your platform.